**Judging advisor cost by totals instead of call counts**

Counting consults alone can mislead. In Anthropic's tests of the beta advisor tool (`advisor_20260301`) in the Claude Messages API, one prompt change raised the number of advisor calls and still lowered overall cost, since every call produced less output. The change was a line in the user message asking the advisor model directly for brief guidance. For the best balance of cost and quality, add timing guidance on when to call the advisor, taken from the suggested coding-task system prompt or the alternative block written for Claude Haiku 4.5 coding workloads.